Delete file, the Compliance API endpoint that handles both chat files and project files for Claude Enterprise organizations, does not reach a copy of the file that sits in a chat's session in the cloud. Deleting the chat removes the sessions that were started for that chat. It stops there: any sessions that those sessions went on to start are not deleted.